**It launched my small tool but stumbles on the big app**

Jonas typed `/run` in Claude Code on a little command-line utility, and it started with no configuration. On his company's billing service, which needs a database and an env file, the launch is hit or miss.

The bundled `/run` and `/verify` skills, which launch an app to check changes against it, work without setup because they infer how to start it. They use the project type (CLI, server, TUI or browser-driven) and what is in the README, `package.json` or `Makefile`.

That inference gets unreliable for projects that need more than a standard launch: a database, an env file, a graphical session or a multi-step build. For the billing service, Jonas can run `/run-skill-generator`, which records the launch recipe instead.